**Q: I turned thinking off on Claude Sonnet 5.5, so why do I still see thinking blocks in my agent's responses?**

If you used `between_tools`, that's expected. It is how thinking is turned off on Claude Sonnet 5.5:

```json
{
  "thinking": {"type": "between_tools"}
}
```

In this mode Claude Sonnet 5.5 does not think before responding. It does write short updates between tool calls, and the Claude API returns those updates as thinking blocks, which is what you're seeing. Your response handling should allow for them.

Switching to `thinking: {type: "disabled"}` won't remove them, because Claude Sonnet 5.5 answers that setting with a 400. The other supported route is to leave thinking on and run at a lower effort.